`employment-legal`, `product-legal` and `ip-legal` are Claude for Legal plugins from Anthropic, each matched to a role and a first command in the project's QUICKSTART.md. The `employment-legal` plugin is listed for employment lawyers and HR counsel, starting with `/employment-legal:wage-hour-qa`. Product counsel get `product-legal`, whose first command is `/product-legal:is-this-a-problem`. IP lawyers and patent agents use `ip-legal` and open with `/ip-legal:clearance`.